**Claude Tag bundles and the self-hosted Agent Proxy**

A Claude Tag bundle that applies to your runners' sessions is where you allow the hosts those sessions reach through Claude Code's self-hosted Agent Proxy (public beta). Allow each host that sessions need, other than the Anthropic API's host and the Anthropic hosts allowed by default. A host that needs a sign-in gets a credential, and a host that doesn't gets a **Domain** entry. To keep a credential's value on the proxy's side, use a secret reference.